Two addresses that open the same page in a browser puzzled the developer of a museum audio-guide script generator. The identity server stamps its tokens with `https://idp.example.com:443`, while the address registered with Claude Platform is `https://idp.example.com`. Every sign-in returns `401` `authentication_error`.

Workload Identity Federation (WIF), which exchanges an identity provider's JWT for a short-lived Anthropic token, compares these values as text. The JWT's `iss` claim must equal the registered `issuer_url` byte for byte, including the scheme, the port and any trailing slash. One differing character fails verification, so the explicit `:443` is enough.

This command prints the value that the token really carries:

```bash
jq -rR 'split(".")[1] | gsub("-";"+") | gsub("_";"/") | @base64d | fromjson | .iss' <<< "$JWT"
```

The registered `issuer_url` has to match that output exactly.